**We tag support tickets with the Claude API. I need a category and one sentence, but I'm paying for three paragraphs each time. What's the fix?**

Specify the exact output shape in the prompt, and ideally include an example of it. That is the way to shorten Claude's visible responses and cut output tokens. For ticket tagging, the instruction could read:

```text
Reply with exactly two lines.
Category: <one word>
Summary: <one sentence>

Example:
Category: Billing
Summary: The customer was charged twice for one order.
```

Lowering `max_tokens` won't do this job, since the model never sees that value and the reply is simply cut off when it hits the cap. The prompt shape governs the visible answer. If reasoning is the long part, adjust the effort parameter instead.